The voice chosen the first time a person starts Claude's beta voice mode is not permanent. Several options exist, and on the web or Claude Desktop each can be heard before deciding: one click on an option starts a preview and a second click ends it. These options are found by opening Settings > General and scrolling down to the area named Voice settings.